Final exposure in the matter-close skill, part of the litigation-legal plugin in Anthropic's claude-for-legal repository, has three parts. The first is the actual cost to the company, made up of the settlement amount, fees, and any injunctive or structural cost. The second compares that cost with the initial exposure range set at intake, asking "did we call it?" The third applies only if the matter was reserved, and records reserve accuracy as the booked amount versus the actual one.